ListThreadEvents lists the past events of one session thread in Claude Managed Agents (beta), where a thread is a subagent's event stream in a multiagent session. ListThreads works one level up and lists the threads of a session. Both return paginated results.

```
GET /v1/sessions/{session_id}/threads/{thread_id}/events   ListThreadEvents
GET /v1/sessions/{session_id}/threads                      ListThreads
```